**Is there anything in the Claude marketplace for working with Amazon Ads?**

Yes, the Claude marketplace lists a plugin named Amazon Ads by Markifact. Its purpose is stated in the first line of its listing: "Create, manage and report on Amazon Ads in Claude." That wording covers three kinds of work, namely setting up new advertising, adjusting what already runs, and pulling reports on it. The listing attributes the work to Markifact's Amazon Ads MCP, which it says builds campaigns, manages settings such as budgets and bids, and runs reports. These descriptions are the listing's own claims about the plugin.